A concert calendar turns venue announcements into records with a fixed set of fields: artist, date, door time. Claude does this in bulk against a schema, and the loader inserts anything marked successful. One morning a single malformed record stops the import.

The calendar combines structured outputs, which shape Claude's reply to a schema, with the Message Batches API for asynchronous bulk processing. In a batch, the result type `succeeded` says that the request was successful and that the message is included. With structured outputs, such a result might still fail to match the schema in rare cases.

The loader should check the stop reason, found in the message's `stop_reason` field, before it uses a `succeeded` result. On models later than Claude 5.5, a stop reason can tell you when the mismatch happened.